A `stop_reason` of `"refusal"` on a Claude API on-demand compaction request (beta `compact-2026-09-04`) means that the summarization call was declined. That call runs under the same safeguards as any other request, and `stop_details` identifies the policy category behind the refusal. The application should continue without a summary. The same handling applies to `"end_turn"`, which on a compaction request indicates that the call returned no text. Both arrive as a 200 with empty `content`, and compaction can be attempted later.